A CAD engineer generated a batch of bracket variants. One failed to rebuild and another was passed over, so neither has results. She wonders whether they should score zero or simply vanish from the comparison.

The `trade-study-report` skill in Claude for Manufacturing does neither. When options come from a `design-space-explore` variant manifest, the file that records each generated variant, the skill looks at status before any scoring happens. Two values trigger special handling:

```
status: regeneration_failed
status: skipped
```

A variant with either value is listed as an unevaluated option, excluded from the ranking, and stated as excluded. The rule is "never scored, never silently dropped from the list." Her two brackets stay visible in the report as options that were not evaluated, and the ranking covers only the variants that were.